The `tres-tx-story` skill in the TRES Finance plugin for Claude Code sizes its SVG diagram from N, the number of non-gas arrows (outflows plus inflows). Each arrow row takes 34px of vertical space.

```
node_centre_y = 50 + (N × 34) / 2
SVG height    = node_centre_y + node_radius + 80
```

The 80 covers the gas arrow, its label and padding. The gas arrow hangs 60px below the bottom of the left wallet circle. The minimum SVG height is 230px.